**Isn't batching a minor optimization for agents?**

*I filed the Batch API under "nice to have." Our Claude agent reprocesses historical records with no human involved. Worth the engineering time?*

It deserves a higher place on your list. For unattended agent work, batching ranks second among the free levers, meaning those that cut spend without lowering quality. Prompt caching is the only one larger.

Reprocessing historical records is a backfill, one of the typical fits. Evaluation runs are another, and so are scheduled jobs, such as an issue-triage agent that runs on a recurring basis. The Batch API bills every token at 50% off, cached ones included, provided you can wait up to 24 hours for results. It doesn't combine with fast mode, message threads, or Claude Managed Agents sessions.